**Questions and answers on the Tahoe Lead Removal Project's legal and regulatory work with Claude**

The Tahoe Lead Removal Project is a community group that pressed for lead telecommunications cables to be removed from Lake Tahoe. These answers reflect Anthropic's case study and the statements of project organizer Evan Dreyer.

**Why did the group pick Claude?**
It wanted a tool that could process large volumes of technical content and give reliable analysis for stakeholder communications. Dreyer reported: "When I tried other models, the quality was much lower, especially when it came to report creation. It wasn't even close."

**Why did reliability matter so much?**
According to Dreyer, any inaccuracy could have exposed the project to legal challenges, so its analysis needed complete objectivity. He called Claude's capabilities transformative for producing defensible, fact-based research.

**How were the legal filings handled?**
The team reviewed complex filings from both sides of the dispute with Claude. This allowed it to follow the arguments and the differences in opinion without needing to reach its own conclusions and without being overly swayed by partisan writing.

**What did the regulatory work involve?**
The case study reports that Claude helped synthesize requirements from seven agencies into comprehensive permit applications demonstrating that removal was feasible. Environmental reports generated with Claude were used in permitting across those seven agencies.

**What was the outcome?**
Days after the first regulatory authorization was received, in September 2024, AT&T announced that it planned to proceed. In November 2024 the company finished removing over six miles of lead cable in less than two weeks. The case study describes this as the end of a 70-year environmental issue.